**Keeping usage documentation inside the slash command file**

Usage notes for a Claude Code slash command can live in the command file itself, placed before the implementation. A sample `/feature` command shows its simplest call under Basic Usage and a call with an option under Advanced Usage:

```markdown
/feature analyze src/
/feature analyze src/ --detailed
```

The `--detailed` form is described as adding a feature breakdown by file, usage patterns and optimization suggestions. Numbered Use Cases follow, each giving one invocation and a single line explaining it. Anthropic's plugin-dev plugin titles this pattern "Embedded Examples" in `documentation-patterns.md`, a reference of its command-development skill.